Teams in design, marketing, sales and support need three things from a product update: word of upcoming work that touches them, notice of what to prepare, and a way to give input. That is the view of the stakeholder-update skill in Anthropic's product-management plugin (repository anthropics/knowledge-work-plugins), whose cross-functional partner template answers those needs in four parts. "What's coming" lists features or launches with dates. "What we need from you" holds a specific ask, its context and a deadline. "Decisions made" explains how each decision affects the partner's team, and "Open for input" names topics for feedback and how to provide it.